To match an actual dot, parenthesis or square bracket in a command or a code edit, a regex has to escape it. An unescaped `.` stands for any character, so a literal dot is written `\.`. Literal parentheses are written `\(` and `\)`, and literal brackets `\[` and `\]`. Ordinary letters need no such treatment because they match themselves. The pattern below escapes both a dot and an opening parenthesis:

```yaml
pattern: console\.log\(
```

This escaping guidance for hookify rules, markdown files that show a message when a pattern matches, comes from the hookify plugin's writing-hookify-rules skill in anthropics/claude-plugins-official.